**Bug or intended behavior? Four reports after a Claude Code update**

Support teams can use this triage table for reports that follow an update to Claude Code 2.1.305 (October 20, 2026) or 2.1.307 (October 21, 2026).

| Report | Explanation |
|---|---|
| "The `y` key does nothing when I delete in `/artifacts`." | This is intended. Version 2.1.305 removed `y` and `n` as answers to the delete confirmation. Press 2 to delete, 1 or Enter to keep, or Esc to cancel. |
| "A plugin lost its `allowed-tools`." | This is intended when two conditions hold: Claude Desktop mounts the plugin by path, and the organization's managed settings set `allowManagedPermissionRulesOnly`. Version 2.1.305 made that change. |
| "The turn ended with an error after a tool call could not be parsed." | Version 2.1.307 improved this recovery, and Claude Code retries an unparseable call up to twice. The turn still ends with an error when the retries run out. |
| "Rootless podman or Chromium needs a user namespace inside the Linux sandbox." | Version 2.1.305 added `sandbox.allowNestedUserNamespaces`, which lets sandboxed commands on Linux create user namespaces. |

The last row needs care before anyone recommends the setting. Commands that are allowed to create user namespaces can get around the sandbox's file protections, so the person asking should hear that trade-off first. For the second row, check how the plugin is mounted and what the managed settings contain before treating the report as a defect.